**Test asserts both repo arrays are empty. Good enough to mark a Bundle "no GitHub access"?**

It isn't. In the beta Claude Tag API, available to Claude Enterprise organizations only, a Claude Tag Bundle has a write access list and a read-only list. A read can return this while the Bundle still holds access:

```json
{
  "type": "bundle_repositories",
  "bundle_id": "capp_011CZkZjLP1cWxj5EtMmdgbq",
  "repositories": [],
  "read_only_repositories": []
}
```

Some access never appears in `repositories` or `read_only_repositories`. Access to a personal account's repositories is one example. Your assertion establishes that both lists have no entries, and its label should say only that. It can't establish that the Bundle gives Claude no way into GitHub from the Slack locations where the Bundle is attached.